**Must my app tick every box before tool search is justified?**

*We route several MCP servers into one Claude API app, roughly 250 tools in total. Wrong-tool calls aren't a problem yet, so I figured we don't qualify.*

You qualify already. The tool search tool, which lets Claude search your catalog and load only the definitions it needs, is recommended when any single condition holds:

- You have 10 or more tools available.
- Your tool definitions take up more than 10k tokens.
- Tool selection accuracy falls as you add tools.
- You aggregate multiple MCP servers (200+ tools).
- Your tool library keeps growing over time.

Your setup meets the first and fourth conditions outright. Declining accuracy is one trigger among five, so there's no need to wait for it to appear.